# The BetaSkill object

When the Claude API's beta Create Skill endpoint (`POST /v1/skills`) succeeds, its answer is a `BetaSkill` object. The object carries `type`, `id`, `display_name`, `latest_version_id`, `source`, `created_at` and `updated_at`. Two kinds of field need little explanation: `type` is `"skill"` in every case, and the creation and update times are written in ISO 8601 format. Three other fields deserve closer study.

## Identity

The `id` field uniquely identifies the Skill. A typical value looks like `skill_01JAbcdefghijklmnopqrstuvw`, but this is an example and not a fixed pattern: both the format and the length of Skill IDs may change over time.

## Versions

A Skill holds one or more Skill Versions, and never zero. The `latest_version_id` field gives the ID of the newest one, and a reference to `latest` resolves to that same version. Since at least one version always exists, the field is always set.

## Origin

The `source` field tells where the Skill comes from. In JSON it is an object, for example `{"type": "custom"}`, and there are four possible values:

| Value | Meaning |
|---|---|
| `"custom"` | The platform user authored the Skill, and it is private to their workspace. |
| `"anthropic"` | Anthropic published the Skill, and it is shared and read-only. |
| `"anthropic_example"` | The Skill is a sample published by Anthropic. |
| `"plugin"` | The Skill was resolved from an installed plugin. |